**Isn't the idle event always the cue to respond to tool calls?**

*Long-time Claude Managed Agents user. My mental model is: session goes idle with `requires_action`, then I answer. A colleague says that has exceptions.*

Your colleague is right, and there are two. The first is async tools: each call is answered at its own event, not from an idle. The second is a dynamic workflow run, the mechanism for work with many pieces such as hundreds of documents. A run's threads cross-post their tool calls to the primary thread, and you respond as each event arrives, without waiting for a `requires_action` idle.

The replies themselves don't change in either case: `user.tool_confirmation` with `tool_use_id` for an approval, `user.custom_tool_result` with `custom_tool_use_id` for a custom tool. Managed Agents is a beta feature.